**Finding your tool in a stream of JSON lines**

Kwame, a site reliability engineer, asked Claude Code for detailed machine-readable output while testing a dice tool. The first tool call he spots isn't his, and he suspects his server was ignored.

He ran `claude -p` with `--output-format stream-json --verbose`, which prints one JSON object per line. Other tool calls can appear before his. His tool is `roll_dice` on an MCP server, a program that gives Claude tools, registered as `quickstart`. He should look for the `tool_use` block whose `name` is `mcp__quickstart__roll_dice` and the `tool_result` block after it. Surrounding fields are removed here:

```text
{"type":"tool_use","name":"mcp__quickstart__roll_dice","input":{"count":3,"sides":20}, ...}
{"type":"tool_result","content":[{"type":"text","text":"Rolled 3d20: [9, 14, 5] total=28"}], ...}
```

The `input` holds the arguments Claude chose, and the `tool_result` content carries the text his server returned. Together they confirm that the tool ran.